**Self-test: building a PDF request for the Claude Messages API**

*1. What does the content block for a base64 PDF look like?*

It has the type `document` and a `source` object with three fields: `"type": "base64"`, `"media_type": "application/pdf"` and `"data"`, which holds the encoded string. The PDF is transmitted as part of the request.

*2. A Python developer wrote this block to turn on prompt caching, where `pdf_data` is the encoded PDF. What should move?*

```python
{
    "type": "document",
    "source": {
        "type": "base64",
        "media_type": "application/pdf",
        "data": pdf_data,
        "cache_control": {"type": "ephemeral"},
    },
}
```

The `cache_control` key belongs one level up, on the block itself, as a sibling of `"type"` and `"source"`:

```python
{
    "type": "document",
    "source": {
        "type": "base64",
        "media_type": "application/pdf",
        "data": pdf_data,
    },
    "cache_control": {"type": "ephemeral"},
}
```

Caching the document in this way improves performance when queries about it repeat.

*3. Does the question go before or after the PDF?*

It goes after. The recommended order puts PDFs before text, so the text block with the question follows the `document` block.

*4. Which page numbers should a prompt mention?*

Prompts should use logical page numbers, which are the ones visible in a PDF viewer.

*5. Match each goal to the feature that pairs with PDF support: (a) analyzing one report again and again, (b) handling a high volume of documents, (c) turning details from a document into inputs for your own tool.*

Goal (a) calls for prompt caching, goal (b) for batch processing with the Message Batches API, and goal (c) for tool use, in which Claude extracts specific information from the document to serve as tool inputs.